`api-key-in-typescript` is an example rule in the README of hookify, a plugin in Anthropic's claude-plugins-official repository that creates hooks from markdown files. The rule uses `event: file` and two `regex_match` conditions, one on `file_path` and one on `new_text`. It flags hardcoded credentials in TypeScript files, and its message advises using environment variables instead.

```markdown
---
name: api-key-in-typescript
enabled: true
event: file
conditions:
  - field: file_path
    operator: regex_match
    pattern: \.tsx?$
  - field: new_text
    operator: regex_match
    pattern: (API_KEY|SECRET|TOKEN)\s*=\s*["']
---

🔐 **Hardcoded credential in TypeScript!**

Use environment variables instead of hardcoded values.
```